**Onboarding briefing: what refusal fallback does in the Anthropic SDKs**

New team members who work on declined requests should know four things about the refusal-fallback middleware, an interceptor that is included in the Anthropic SDK.

**It is off until someone registers it.** Installing the SDK does not activate it. After registration, a request that Claude declines, which comes back with `stop_reason: "refusal"`, is automatically sent again to a fallback model.

**It covers the beta messages path.** The behavior applies to requests sent through the following call path, whose spelling depends on the language.

| SDK | Call path |
| --- | --- |
| C#, Go | `client.Beta.Messages` |
| Java | `client.beta().messages()` |
| PHP | `$client->beta->messages` |
| Other SDKs | `client.beta.messages` |

When you read a call site, check that it uses the path in this table before you assume that fallback protects it.

**Streaming calls can still end in a refusal.** On a streaming request, the middleware may return the refusal to the calling code and send nothing further, even when an untried fallback model remains. Code that consumes a stream therefore keeps its own branch for `stop_reason: "refusal"`.

**The resent request travels only part of the chain.** It passes through the middleware registered after the refusal-fallback middleware and through none registered before it. If you add a logger or a request annotator that must handle the request to the fallback model, put it later in the registration list than the refusal-fallback middleware. A logger placed earlier never sees that second request go out.